Getting Anthropic's sales plugin into Claude Code takes two commands in order. The first, `claude plugin marketplace add anthropics/knowledge-work-plugins`, adds the marketplace, and the second, `claude plugin install sales@knowledge-work-plugins`, installs the chosen plugin. Cowork users take another route and install from claude.com/plugins. Both paths lead to the plugins in the GitHub repository anthropics/knowledge-work-plugins.